# Briefing: What the Zoom Plugin's `meeting-sdk/linux` Skill Contains

**Where it lives.** The skill belongs to the partner-built Zoom plugin in Anthropic's anthropics/knowledge-work-plugins repository on GitHub. Its subject is headless meeting bots, programs with no graphical interface, built on the Zoom Meeting SDK for Linux. It addresses server-side participation in meetings, raw media capture, transcription and meeting automation powered by AI.

**How it is configured.** The skill's front matter sets `user-invocable: false` and lists eight trigger phrases:

```yaml
user-invocable: false
triggers:
  - "linux meeting bot"
  - "headless zoom bot"
  - "meeting sdk linux"
  - "zoom raw recording linux"
  - "meeting transcription bot"
  - "zoom docker bot"
  - "pulseaudio zoom"
  - "meeting sdk raw data"
```

**Where it sends Claude first.** For a user who wants a bot that joins a Zoom meeting automatically and records it, the starting file is `meeting-sdk-bot.md`. It holds the design of a resilient bot with retry logic, the orchestration of raw recording and the cloud-recording handoff.

**Which architectures it documents.** The file `concepts/high-level-scenarios.md` presents production bot architectures as four numbered scenarios: scenario 1 is a transcription bot, scenario 2 a recording bot, scenario 3 an AI meeting assistant and scenario 4 a quality-monitoring bot.

**Which outside material it cites.** The official documentation is at https://developers.zoom.us/docs/meeting-sdk/linux/. Two Zoom sample repositories on GitHub are linked as well: `zoom/meetingsdk-linux-raw-recording-sample` for raw recording, and `zoom/meetingsdk-headless-linux-sample` for headless bots.